**Every session request I've written for Claude Managed Agents uses an object for `agent`, with a type, ID and version. Is that long form mandatory once MCP is involved?**

No. A session can name its agent either as `{"type": "agent", "id": "agent_abc123", "version": 1}` or as a plain ID string, and the string works for an MCP-enabled agent:

```bash
curl -X POST https://api.anthropic.com/v1/sessions \
  -H "Content-Type: application/json" \
  -H "x-api-key: $ANTHROPIC_API_KEY" \
  -H "anthropic-version: 2026-10-21" \
  -H "anthropic-beta: managed-agents-2026-04-01" \
  -d '{
    "agent": "agent_abc123",
    "environment_id": "env_abc123",
    "async_tools": { "type": "enabled" },
    "vault_ids": ["vlt_abc123"]
  }'
```

Ordering is the firm requirement: a session needs an agent that already exists, so create it first with `POST /v1/agents`, declaring the MCP server there. Then start the session, with `vault_ids` naming the vault that holds credentials for that server's URL.